"Avoid contractual commitments" is a guardrail recommended for customer service chatbots built on Claude. It requires the deploying team to ensure two things: the agent promises nothing without authorization, and the agent enters no agreement without authorization. The test in each case is what the agent is authorized to do. This guardrail belongs to a wider set of input and output protections for a support deployment, alongside hallucination reduction, jailbreak mitigation, competitor mention filtering and removal of personally identifiable information (PII).